**Sessions that won't start without provider connection settings in Claude Desktop**

When a Chat, Cowork or Code session refuses to start in a third-party Claude Desktop deployment, the provider connection settings may be missing, invalid or still not fetched from the organization's server. Version 4.29.0 (2026-10-27) stopped sessions from starting in those three states and made Claude report the problem immediately. If a configuration was fetched but holds no usable connection settings, the person sees the "Configuration sync issue" banner, which since that release directs them to their administrator and offers "Copy report for IT".